**Checking trace delivery with AWS credentials**

Nadia's insurance company reaches Claude through AWS. She was handed a command for checking trace delivery that points at `api.anthropic.com` with a bearer token, but what she holds is an AWS access key, a secret key and a session token.

On Claude Platform on AWS, the telemetry destination test goes to a regional AWS host and is signed with SigV4:

```bash
curl https://aws-external-anthropic.$AWS_REGION.api.aws/v1/organizations/telemetry_destinations/$DESTINATION_ID/test \
    -X POST \
    -H 'anthropic-version: 2026-10-21' \
    --aws-sigv4 "aws:amz:$AWS_REGION:aws-external-anthropic" \
    --user "$AWS_ACCESS_KEY_ID:$AWS_SECRET_ACCESS_KEY" \
    -H "x-amz-security-token: $AWS_SESSION_TOKEN" \
    -H "anthropic-workspace-id: $ANTHROPIC_AWS_WORKSPACE_ID"
```

The region appears in both the host name and the signing string. The session token travels in `x-amz-security-token` and the workspace ID in `anthropic-workspace-id`. `DESTINATION_ID` starts with `tdst_`. The endpoint sends one test span and returns 200 whether or not it was delivered, so Nadia checks `result.type`.